**Our security team needs to sign off on Claude Cowork before launch. Where do I get material for them, and does all the setup work have to wait until they finish?**

Build the review packet from two places: the Anthropic Trust Center and the article titled "Use Claude Cowork safely." Together they give your reviewers the material for assessing an Enterprise deployment of Claude Cowork. The setup work doesn't have to pause in the meantime. The security review can run in parallel with the rest of the technical setup phase (Phase 1 of the rollout), which covers identity, access controls, connectors and deployment. Start the review early and let it proceed alongside those steps.